The usage dashboard for a cookbook-editing tool shows input counts rising by roughly a third when the same manuscripts go through a newer Claude model. The publisher's developer suspects a bug that duplicates text and starts planning a rollback.

The jump matches a known difference: the same text costs about 30% more tokens on Claude 4.7 and later models than on older ones. Any comparison based on tokens therefore makes the newer models look more expensive by construction, whatever they deliver.

The measure to use is cost per solved task. The developer runs one set of recipe chapters through both models, counts how many edits come back acceptable, and divides each model's total spend, failed attempts included, by that count. This figure accounts for the extra tokens along with how often each model gets the job done, and it is the one to base the rollback decision on.